**Where `client_secret_basic`, `client_secret_post` and `none` appear**

Three sibling attributes, `client_secret_basic`, `client_secret_post` and `none`, show up in the token refresh settings of MCP OAuth credentials when the Anthropic Terraform provider (public beta) lists a vault's contents. Reaching them in the `anthropic_beta_vault_credentials` data source means going from `items` to `auth`, then `mcp_oauth`, then `refresh`, and finally to their shared parent, `token_endpoint_auth`.

```text
token_endpoint_auth
  client_secret_basic
  client_secret_post
  none
```